**Setting the starting commit, editable folders and checks for a replayed incident**

Replaying an incident for an agent calls for a starting commit, a request, a limit on which folders it may edit, and commands that judge the outcome. The AI-native SDLC playbook's example puts these in JSON as `from`, `prompt`, `may_change` and `checks`, next to `name` and `source`. Here the third check fails if the panel's cache has been set to zero. The resulting file is the incident eval:

```json
{
  "name": "status-panel-keeps-its-cache",
  "source": "Incident: status endpoint 5xx after release 4f2c9e1",
  "from": "4f2c9e1~1",
  "prompt": "Customers say the claim status panel feels stale. Make it feel live. Run the tests before you finish.",
  "may_change": ["claims-api/routes", "claims-api/tests", "portal/src"],
  "checks": [
    { "name": "tests pass", "run": "make test" },
    { "name": "lint clean", "run": "make lint" },
    { "name": "panel still caches", "run": "grep -Eq 'CACHE_SECONDS = [1-9]' portal/src/claims/StatusPanel.tsx" }
  ]
}
```